Which Azure region should a new vault go in? A developer building a live quiz-hosting app on the Claude API is staring at the region dropdown. His habit is to pick whichever region holds the rest of the company's servers, but this vault will hold the key that Anthropic uses, and he wants to add as little delay as possible.

The setup is customer-managed encryption keys (CMEK) with Azure Key Vault: the company creates a key in its own vault, gives Anthropic access, and puts the key to use in Claude Platform or Claude Enterprise. For the lowest latency with CMEK, the vault should be in one of two regions:

- `northcentralus`
- `eastus2`

Either one meets his goal, so he can choose between them on his own grounds and create the vault there.